Why does the setup need a second GitHub secret? A developer on a freight-quote calculator asks this in code review, having assumed the token in `GITHUB_TOKEN` covers everything the agent does. In Claude Managed Agents it doesn't, because two credentials do two jobs.

The `authorization_token` on the `github_repository` resource is the repository clone token. An Anthropic-side git proxy injects it for `git pull` and `git push`. The GitHub MCP server authenticates separately, with an OAuth credential stored in a vault whose ID goes in `vault_ids`. Both are supplied at session creation in the Python SDK (beta):

```python
import os

session = client.beta.sessions.create(
    agent=agent.id,
    environment_id=env_id,
    vault_ids=[vault_id],  # GitHub MCP OAuth credential
    resources=[{
        "type": "github_repository",
        "url": "https://github.com/owner/repo",
        "authorization_token": os.environ["GITHUB_TOKEN"],  # clone token
    }],
)
```

For a pull request, the push relies on the clone token and the MCP `create_pull_request` call relies on the vault. The clone token is not MCP authentication.